At a whiteboard, a startup's infrastructure lead is trying to list what an automated helper would need before it could share overnight incident duty. Anthropic CI engineer Sachin Malhotra, who built his team's on-call agent on Claude Tag, gave a list of four in his article of August 18, 2026. The agent needs memory, so it remembers what's been done. It needs connections and access, so it can investigate, understand and act. It needs schedules, so it knows when to get back to work, and instructions, so it knows what to do. In Malhotra's setup, Claude Tag holds memory across the on-call Slack channel, has a service account with access to tools such as Datadog or Grafana, takes scheduled routines from natural language prompts, and follows standing instructions kept as markdown skills in GitHub.